**Wrong types or invented parameters in Claude's tool input**

Tool calls from the Claude API can go wrong in two related ways: an argument arrives with the wrong type, or Claude supplies a parameter that the schema never declared. Mistyped arguments point to an ambiguous schema, and invented ones point to over-generation when strict mode is off. For wrong types, adding `input_examples` (sample inputs for the tool) is one remedy. For both problems, provided the schema stays inside the supported subset of JSON Schema, the remedy is `strict: true`.